**Which key lets me select text the terminal's normal way, just once, in Claude Code fullscreen?**

It varies by terminal. Hold the key while you click and drag:

* **Terminal.app**: `Fn`
* **iTerm2**: `Option`
* **VS Code, Cursor, Devin Desktop**: `Shift`, or on macOS `Option` if the `terminal.integrated.macOptionClickForcesSelection` setting is enabled
* **Most others**: `Shift`

Fullscreen rendering (a research preview) captures the mouse, but with the key held your terminal handles the selection and doesn't pass it to Claude Code, so shortcuts like `Cmd+C` copy what you highlighted. Claude Code's on-screen hint displays the right key. Over SSH or inside tmux it can't always tell which terminal you're connecting from, and the hint lists candidate keys instead.